monday.com appears in Claude as an interactive connector, a tool that shows up inside the conversation by means of MCP Apps. In its January 26, 2026 announcement, Anthropic said users can do several things with it directly in Claude: manage their work, run projects, update boards, smartly assign tasks and visualize progress with insights.